**An overnight cleanup step gets refused**

Hana, a build engineer, runs Claude Code unattended each night. One step used to wipe the whole directory the job was working in. Now the deletion is refused overnight, and when she tries the same thing at her desk, Claude Code stops and asks her first.

This is intended behavior. Claude Code 2.1.330 (November 20, 2026) changed more `rm` commands to ask for approval when they are aimed at one of these targets:

- the root
- the home folder
- a top-level folder
- the working folder

Where nobody can answer the approval request, such commands are refused. Hana's step pointed `rm` at the working folder, so in her own session she gets a prompt she can approve, while the night job, with no person present, gets a refusal.